**We set a vault credential's networking to `unrestricted` because our vendor has many hostnames. How bad is that?**

It widens where the real key can go. With `unrestricted` on an environment variable credential, Claude Managed Agents (beta) replaces the placeholder with the actual secret in requests to any host the environment lets the sandbox reach, whether or not that host belongs to your vendor.

Switch the credential's `networking` (`Networking` in C# and Go) to `limited` and enumerate the exact hosts the key is for. A wildcard is the wrong shortcut, and so are shared-hosting domains and hosts that echo request headers, since responses reach the sandbox unredacted. While you are editing, tighten the second setting too: `injection_location` should allow request headers only, once you have checked that the service reads the key from a header.